The ticket-triage skill in Anthropic's customer-support plugin ranks support tickets from P1 (Critical) to P4 (Low) and offers a rule for uncertain cases: when the priority is in doubt, err on the side of higher. Its reasoning is that de-escalating a ticket is easier than recovering from a missed SLA, the response-time expectation attached to each priority. Under the skill's framework, a P2 ticket calls for a response within 4 hours and a P3 ticket within 1 business day.